The output cap, which bounds the tokens in an agent turn, affected spend differently for each model in Anthropic's internal repository-task benchmark. Moving it from 16,384 to 64,000 tokens took Claude Opus 5.5 from $3 to $4 USD per attempt and Claude Fable 5.2 from $6 to $19 USD, both computed at list prices. Claude Fable 5.1 rose from $8 to $13 USD. Its figures were priced on another basis, as a customer is billed with a 5-minute prompt cache.